**Decision guide: which credential type did your organization block in Claude Code?**

Claude Code can authenticate with a Console API key or with a Claude subscription login, and an organization can block either one. The two errors look alike, but their fixes point in opposite directions.

**The message says "disabled API key authentication."** The admin of your Console organization turned off key authentication, and the API is rejecting the key that Claude Code sends. This wording needs Claude Code v2.1.169 or later.

- For interactive work, remove whatever supplies the key and sign in with your claude.ai account through `/login`.
- For automation that needs a key, ask the organization admin to re-enable API key authentication in the Console.

**The message says "disabled Claude subscription access."** The full text is:

```text
Your organization has disabled Claude subscription access for Claude Code · Use an Anthropic API key instead, or ask your admin to enable access
```

Here the API isn't accepting subscription logins for your Claude organization. No local setting, environment variable or CLI flag restores that access, so choose by your role and need:

- To keep using the subscription, ask your admin to enable Claude Code access for the organization.
- To work without the subscription, authenticate with a Console API key.
- If you are the admin and no option to enable access is visible, contact Anthropic support at support.claude.com.

**You see an error code.** The Claude Agent SDK and Claude Code's `-p` non-interactive mode report the subscription block as `oauth_org_not_allowed`. Treat that code as the second case and pick from the same three options.